**Q: I've got a whole folder of customer call transcripts and no time to reread them all. I mostly want to know what keeps coming up and how often. Is there something in Claude Cowork for that?**

Use `/call-summary`, one of the skills in the Sales plugin for Claude Cowork. It takes a folder of call transcripts and clusters them into themes. The themes come with counts and with quotes, so you can see how often a topic appears and read what was said about it. The skill is part of the Sales plugin, which may not be available to you yet if an admin manages plugins.